**Fields of a `tunnel_certificate` object**

A certificate object from List Tunnel Certificates, the deprecated Admin API beta endpoint `GET /v1/organizations/tunnels/{tunnel_id}/certificates`, appears in an example response with seven fields: `id`, `archived_at`, `created_at`, `expires_at`, `fingerprint`, `tunnel_id` and `type`. The endpoint is superseded by `/v1/tunnels` on the Claude API.

```json
{
  "id": "tcrt_01JmWq4ZxnBvR7tKpY2sLdH9",
  "archived_at": "2024-11-01T23:59:27.427722Z",
  "created_at": "2024-10-30T23:58:27.427722Z",
  "expires_at": "2024-10-30T23:58:27.427722Z",
  "fingerprint": "9f86d081884c7d659a2feaa0c55ad015a3bf4f1b2b0b822cd15d6c15b0f00a08",
  "tunnel_id": "tnl_01Hx9Kp2RtQvMn3sWbYdLcF8",
  "type": "tunnel_certificate"
}
```